The Commit Commands Plugin README, which documents Anthropic's git plugin for Claude Code, shows a feature branch workflow in which `/commit` is run repeatedly during development and `/commit-push-pr` is run when it is time to create the pull request (PR):

```bash
# Develop feature across multiple commits
/commit  # First commit
# More changes
/commit  # Second commit
# Ready to create PR
/commit-push-pr
```

Its separate maintenance workflow is to run `/clean_gone`, which deletes local branches already removed from the remote, after several PRs are merged.